**Counting shipped work**

Ravi maintains an open-source mapping library and asks contributors to add a label whenever Claude Code opened a change for review. People forget, so his figures are unreliable. Some mirrors of the project use merge requests, which complicates the tally further.

For sessions that export OpenTelemetry metrics to his collector, Claude Code keeps two relevant counters. `claude_code.pull_request.count` increments when Claude Code creates a pull request or a merge request, whether it does so through a shell command or through an MCP tool (a tool supplied by a connected MCP server). `claude_code.commit.count` increments when git commits are created via Claude Code.

Both are unitless counts with the standard attributes. Setting `OTEL_METRICS_INCLUDE_REPOSITORY=true` on v2.1.269 or later lets Ravi break them down by repository.